**The Google Drive Listing in the Claude Marketplace**

Google Drive has its own entry in the Claude marketplace, at claude.com/marketplace/plugins/google-drive, under the tagline "Search, read, and upload files instantly." The entry has an "Add to Claude" button. Once Drive is connected, Claude can search through a user's documents, read what is inside files, upload new files and analyze data.

Two of those abilities get more detail in the listing. On search, it says that Claude can locate a particular document even when the user has forgotten its exact name. On reading, it names four kinds of content that Claude can read and analyze: Google Docs, Google Sheets, Google Slides and PDFs. Uploading runs in the opposite direction, with Claude placing files directly into the user's Drive.

The listing also gives four kinds of work for which it considers the connection useful. These are finding project notes, extracting data from spreadsheets, preparing materials for meetings, and organizing files that are scattered across a Drive. Each lines up with one or more of the stated abilities. Finding notes is a matter of search, and pulling figures from a spreadsheet relies on reading Sheets. Meeting preparation can draw on several file types at once, since the relevant material might sit in a Doc, a slide deck or a PDF.